Luis is adding new-mail alerts to his company's MCP server. His first attempt sends only the sender and subject, and client authors ask what happened, when, and how to tell two messages apart.

The MCP Events extension (SEP-3415, Final, created 2026-10-05) fixes the shape as an `EventOccurrence` with four required fields. `eventId` is a string that identifies the upstream event, `name` is the event type name, `timestamp` is an ISO 8601 string for when the event occurred, and `data` is an object that conforms to the event type's `payloadSchema`:

```jsonc
{
  "eventId": "evt_001",
  "name": "email.received",
  "timestamp": "2026-02-19T15:30:00Z",
  "data": {
    "messageId": "msg_xyz",
    "from": "dsp@anthropic.com",
    "subject": "MCP spec review",
    "receivedAt": "2026-02-19T15:29:58Z",
  },
}
```

Luis places the mail details inside `data`. The optional `_meta` object is reserved for protocol and extension metadata, and `payloadSchema` does not govern it.